**What exactly is inside the protection boundary of an MCP tunnel?** Experienced with VPNs, new to Claude Enterprise. I want to know where coverage starts and stops.

The tunnel protects traffic between Anthropic and the tunnel stack that you run in your network. Its TLS session begins at Anthropic and ends at your proxy, the component that decrypts requests and forwards them. That single hop carries the MCP requests and the credentials in them. Two hops fall outside the session: the one from a member's app to Anthropic, which goes through Anthropic's content delivery network (CDN) like any other Claude request, and the one from your proxy to the MCP server. The last hop is unencrypted on an `http://` route.